**Authenticating Create User Profile on Claude Platform on AWS**

Create User Profile on Claude Platform on AWS, the call that registers a platform's end customer, is authenticated with AWS Signature Version 4 (SigV4) rather than an Anthropic API key. In curl, `--aws-sigv4` names the region and the `aws-external-anthropic` service, `--user` supplies the access key pair, and two headers carry the session token and the workspace ID.

```bash
curl https://aws-external-anthropic.$AWS_REGION.api.aws/v1/user_profiles \
    -H 'Content-Type: application/json' \
    -H 'anthropic-version: 2026-10-21' \
    --aws-sigv4 "aws:amz:$AWS_REGION:aws-external-anthropic" \
    --user "$AWS_ACCESS_KEY_ID:$AWS_SECRET_ACCESS_KEY" \
    -H "x-amz-security-token: $AWS_SESSION_TOKEN" \
    -H "anthropic-workspace-id: $ANTHROPIC_AWS_WORKSPACE_ID" \
    -d '{"metadata": {}, "name": "Example User"}'
```